Imagine that a person approves a sign-in request with `offline_access`, and **Offline access** is switched off for the app before it exchanges the code. With signing in with Claude (beta), the exchange is refused, but the code remains unused. Re-enabling **Offline access** and resending the code ahead of its expiry is the fix. The refusal is reported as `unauthorized_client`, and if something else triggered that error on a code exchange, your Anthropic account team is the place to go.